# Artifact panel navigation is the same with or without a template

The artifact panel, which holds a Claude artifact beside the conversation, has one set of keys for moving in and out. Tab takes you in and Escape brings you back out, and this works the same for every new artifact opened from a conversation, whether or not a template was used to make it. Legacy artifacts, which have controls at the top of the panel to view the code, copy, or download, lack the Escape route out of the content.